# Decision guide: switch models, wait, or add usage in Claude Code?

A plan limit has stopped your Claude Code session. The right move depends on which limit the message names. Run `/usage` first if you want to see your plan limits and when each one resets.

**The message names the Opus or Sonnet limit.** Switch models. Each of these limits applies to a single model family, so run `/model` and pick a model outside that family. Expect one side effect: prompt caches are kept per model, so the first request after the switch re-reads the entire conversation and gets no cache hits.

**The message names the session or weekly limit.** Leave `/model` alone. Those two limits are shared by every model, and changing models restores nothing. Your options are these:

| Situation | Action |
| :- | :- |
| The work can wait | Wait for the reset time in the message |
| You need usage now on Pro, Max, or Ultra | Run `/usage-credits` to buy additional usage |
| You need usage now on Team or Enterprise | Run `/usage-credits` to request it from your admin |
| You want higher base limits | Upgrade the plan; see claude.com/pricing |

**You are waiting in the Claude Desktop app.** In the Code tab, the session-limit card has a checkbox labelled **Auto-continue when limits reset**. With it checked, the app retries the interrupted turn once the reset passes, and the card displays the retry time. If you don't want work to resume by itself, two changes are needed: clear the checkbox, and turn automatic continue off in the Claude Code CLI as well.